**The `anthropic-beta: ce-plugins-2026-09-01` header**

`anthropic-beta: ce-plugins-2026-09-01` is the beta header of the Claude Plugins API, which is open to Claude Enterprise organizations only. The API accepts the header but does not require it. One condition comes with leaving it out: the request must then send the `anthropic-version` header. This holds for calls such as Create Plugin, `POST /v1/organizations/plugins`.

```
anthropic-beta: ce-plugins-2026-09-01
```